**Matching an exiting pod to its session**

A youth sports league's fixture-planning agent runs on self-hosted Claude Managed Agents on Kubernetes. Two sandbox pods show `Terminating`, and the developer needs to know which belongs to the suspect session before ending anything, since killing processes in another session's pod ends that session's work.

The logs of each pod's `fetch` container record the session ID. He runs this for each `Terminating` pod, with its name in the command:

```bash
kubectl -n cma logs cma-sandbox-x7k2p -c fetch | grep "assigned session"
```

If nothing prints, he adds `--previous` after `fetch`:

```bash
kubectl -n cma logs cma-sandbox-x7k2p -c fetch --previous | grep "assigned session"
```

A pod that still shows no ID gets treated as his session's. He then ends the processes in each pod of his session and leaves pods with other session IDs alone.